"Defendants' argument is meritless" is aggressive in tone, while "The evidence does not support Defendants' position" is measured, and the seed brief decides which a draft should match. Tone is one of four house-style elements. The others are citation format, matched exactly to Bluebook, ALWD or local form, with signals, pincites and parentheticals checked against the local rule; structure, for example CRAC, topic sentences first, or argumentative versus descriptive headings; and length, set by local rule or standing order. All four come from the brief-section-drafter skill in Anthropic's claude-for-legal repository.